**What fires in the Zoom Video SDK for Web when somebody begins sharing, or when my share gets cut off?**

Those cases are covered by two of the three Share-category events in the partner-built Zoom plugin's event-handling guide. `active-share-change` fires when someone starts or stops sharing, and `passively-stop-share` fires when the user is forced to stop sharing. The third, `share-privilege-change`, fires when share settings have changed. The guide's handler for the first event attaches or detaches the share view:

```javascript
client.on('active-share-change', async (payload) => {
  const { state, userId } = payload;
  if (state === 'Active') {
    const element = await stream.attachShareView(userId);
    document.getElementById('share-container')?.appendChild(element);
  } else {
    await stream.detachShareView(userId);
  }
});
```